Short-lived model gateway credentials on a self-hosted Claude Managed Agents server start with an HTTP callback that hands back a signed assertion. From there, two paths exist. The server can exchange the assertion for a token when the `inference.credentials.exchange.*` group is configured. Without that group, the callback's result goes to the gateway as returned. On either path, the `oauth_exchange` value of `inference.credentials.supplier` requires the callback's address in `inference.credentials.assertion.url`.